Oluwaseun is prototyping a local helper process that gives Claude Code access to his lab's instrument logs, and it crashes now and then. His session runs without tool search, so he braces for an expensive re-read of the conversation after every crash.

That re-read doesn't come. His helper is a stdio MCP server, and without tool search its tool definitions load upfront into the request. The prompt cache, which reuses content the API already processed, depends on those definitions staying the same between turns. When a server drops out mid-session with no action on his part, such as its process exiting, Claude Code leaves its definitions unchanged in the next request, so the cache is kept.

Deliberate removal is different. Disabling the server in `/mcp` or removing a tool with a deny rule invalidates the cache.